Who decodes the JSON differs by language when a plain JSON schema goes to the Claude API for structured outputs (schema-conforming responses). In Anthropic's TypeScript SDK example, no decoding code appears, because the request goes through `client.messages.parse()` and the object is ready to read:

```typescript
console.log(response.parsed_output);
```

The C#, Go and Java examples leave that step to the developer. They make a regular Messages create call, search the response content for the text block, and parse the string it holds. The parser is `JsonSerializer.Deserialize` for C#, `json.Unmarshal` for Go, and `ObjectMapper.readTree` from Jackson for Java.